**My chat backend runs many conversations, and I've added `BetaRefusalFallbackHandler`. Where does the state for each conversation live?**

It lives in a `BetaFallbackState` object that you create. In the Anthropic C# SDK, call `BetaFallbackState.Create()` for the conversation, then scope the state around that conversation's calls with a `using` block on `Use()`:

```csharp
var fallbackState = BetaFallbackState.Create();
using (fallbackState.Use())
{
    // calls for this conversation
}
```

The state accompanies the handler, which is set in the client's `Handlers`. The handler provides refusal fallbacks on platforms other than the Claude API and Claude Models on Google Cloud (Anthropic managed), the two where server-side fallbacks are documented. A `claude-sonnet-5-5` request that sends `between_tools` can't use the handler.